Writing a multi-line prompt in Claude Code is easier when Shift+Enter inserts a newline. If you work in Warp, Alacritty or an IDE's terminal, running `/terminal-setup` turns that shortcut on. The command does not cover Apple Terminal. Anyone looking for synchronized rendering and 24-bit color can follow Anthropic's Claude Code team, whose recommended terminal is Ghostty.